**Q: Our CFO asked which financial numbers we should track to show a return on AI. What does Anthropic suggest counting?**

A: Anthropic's Enterprise AI Transformation Guide recommends a comprehensive ROI (return on investment) framework that captures value beyond simple cost savings. Its financial side has two parts. One is hard savings, which come from reduced headcount needs, vendor costs or operational expenses. The other is productivity gains, measured in time saved and output increased. The guide says financial impact matters but is not the whole framework: it treats strategic benefits, such as faster time-to-market for new products, as equally important.